`k12-lesson-differentiation`, a skill in Anthropic's k12-teacher-skills repository, has a layout rule for parallel tier content, meaning the Below, At and Above tiers doing the same lesson phase differently. Such content sits side by side for comparison, at about 25 words or fewer per tier, and never appears as three back-to-back multi-sentence paragraphs. The skill also handles asides: one that runs longer than a sentence, such as a misconception watch-for, a confer prompt or deployment guidance, is set apart as its own note.